**Where's the exit code when Claude runs Bash server-side? And with several commands in one response, which output belongs to which?**

With the Claude API's code execution tool, each shell command yields two blocks. A `server_tool_use` block named `bash_code_execution` carries the command in `input.command`. A `bash_code_execution_tool_result` block follows, and its `tool_use_id` equals the call's `id`, which is how you pair them.

```json
{
  "type": "server_tool_use",
  "id": "srvtoolu_01B3C4D5E6F7G8H9I0J1K2L3",
  "name": "bash_code_execution",
  "input": {"command": "echo hello"}
},
{
  "type": "bash_code_execution_tool_result",
  "tool_use_id": "srvtoolu_01B3C4D5E6F7G8H9I0J1K2L3",
  "content": {
    "type": "bash_code_execution_result",
    "stdout": "hello\n",
    "stderr": "",
    "return_code": 0,
    "content": []
  }
}
```

The exit code is `return_code` inside the `bash_code_execution_result` object: 0 for success, non-zero for failure. Alongside it are `stdout`, `stderr`, and an inner `content` list of captured files.